**Q: I'm working through "Introduction to Model Context Protocol" on Claude Academy. When I type "What's in the @..." into the CLI app, who notices the @? Is the model deciding to go look something up?**

The model is not the one deciding. In the CLI application of that Claude Academy course, the application code recognizes input like "What's in the @..." as a resource request. A resource in the Model Context Protocol (MCP) is information that a server exposes for direct inclusion in prompts.

Having recognized the request, the application code sends a ReadResourceRequest to the MCP server. The server replies with a ReadResourceResult holding the actual content. The exchange runs between the application code and the MCP server, with no tool call from the AI model.